Finding which deals have stalled, which are stage-age outliers, and which have no next step is the work of reviewing a sales pipeline. Claude can do this check across a team's open opportunities, which it pulls in first. On Anthropic's Claude for sales page, the command that runs the review is:

```
/sales:pipeline-review
```